**Fountain**

Fountain is a frontline workforce management platform. Anthropic's customer case study on the company lists it as a small business in the recruiting industry, located in North America, using the Claude Platform. The case study says Fountain partnered with Anthropic to co-create an AI-native Frontline Operating System and describes that system as an industry first.